**A workspace value of `true` means keep the channel**

For a Slack channel that Claude must stay out of, a workspace `enabled` setting of `true` (the field is `Enabled` in C# and Go) rules out removal from Claude Tag, because the removed channel would inherit it and Claude would be on again. Channels shared across an Enterprise Grid need more than this test. To read the value, a Claude Enterprise organization calls List Slack Workspaces in the beta Claude Tag API with `include_inherited` set to `true`, written `includeInherited` in Java and PHP or `IncludeInherited` in C# and Go.